**Prosper Global's AI adoption and governance framework**

Prosper Global's AI adoption and governance framework was under construction when the Claude customer story on the humanitarian organization was written. Nayid Orozco, its AI Solutions and Delivery Manager, said Prosper Global was building the framework "so that expansion stays deliberate and responsible rather than ad hoc." He also said that moving the heavier production work onto the Claude API is what makes that scale "realistic rather than theoretical."